**How to reach crisis support from outside the United States, starting from Claude**

These steps apply to someone using Claude in another country or in a language other than English. For immediate physical danger, an active injury, or a medical emergency, skip them and contact emergency services (112 in much of Europe, 911 in Canada) or go to the nearest emergency room.

1. **Check the resources Claude shows.** The helplines in Claude's crisis support banner are chosen according to your location. They come from a worldwide directory of verified crisis helplines that ThroughLine curates and maintains in its work with Anthropic.
2. **Search the directory yourself if the banner is gone.** Go to claude.findahelpline.com and look for your region. Many helplines provide support in local languages.
3. **Start simply.** Nervousness about reaching out is common. Saying "I'm feeling nervous about this call" is a workable first line, and how fast and how deep the conversation goes is up to you. Responders won't push for details you aren't ready to give.
4. **Keep a second option in view.** Busy periods can bring wait times. You can hold, move from phone to chat, or pick another helpline, since the directory shows more than one for most places.
5. **Consider the safety plan in your language.** Koko's digital safety plan, a short personal guide to warning signs, coping steps, and people to contact, currently supports Chinese, English, French, German, Italian, Japanese, Portuguese, Russian, and Spanish. More languages are added regularly. The plan does not replace a helpline when you are in crisis.